Whether an effort level in Claude Code should be kept or used once decides which control to pick. Suppose you want Sonnet 5 at `xhigh` rather than its default `high`. For a change limited to one session, use the `--effort` flag. When the level should be saved for that particular model, run the `/effort` command, which stores a level for each model separately.